**`generate_prompt_with_examples(schema, query)`**

`generate_prompt_with_examples` is a Python function in the Claude Cookbook guide "Text to SQL with Claude" (September 23, 2024). It builds a few-shot prompt, meaning one that contains worked examples, in five parts: a role line, the schema, the examples, the user's question and an output instruction. The function first defines an `examples` string of query/SQL pairs, then returns this:

```python
return f"""
You are an AI assistant that converts natural language queries into SQL.
Given the following SQL database schema:
<schema>
{schema}
</schema>
Here are some examples of natural language queries and their corresponding SQL:
<examples>
{examples}
</examples>
Now, convert the following natural language query into SQL:
<query>
{query}
</query>
Provide only the SQL query in your response, enclosed within <sql> tags.
"""
```